The Official Rules of the Claude 4 Invite Sweepstakes, a referral promotion that Anthropic ran for Claude.ai users in 2025, stated a total prize value of approximately $40,000. That number described the prizes taken together. The individual prize was a four-month subscription to the Claude Max 5x Plan, which the same rules valued at approximately $400.